Gabbiere is a plugin offered in the Claude marketplace and made by GLP Labs. According to its listing, the plugin shows "What the AI is doing, in plain words, under every action". The same tagline is repeated in Italian right after the English: "Cosa fa l'AI, in parole semplici, sotto ogni azione". Users install it from the listing with the "Add to Claude" link.